**Q: Quick check before I submit 8,000 requests as a Claude API batch: can a few of them include `fallbacks`?**

No, not even one. `fallbacks` belongs to server-side fallback, the beta (`server-side-fallback-2026-07-01`) that retries a refused request on another model, and batch requests don't support it. The failure also isn't limited to the offending request: a single request that sets the field gets the entire batch rejected with a 400 `invalid_request_error`:

```text
requests[{index}] (custom_id='{custom_id}'): The `fallbacks` parameter is not supported for batch requests.
```

The message gives the index and `custom_id` of a request that carries the field. Check all 8,000 requests before you submit, especially if the code that builds them also builds your non-batch requests.